Occasional long stalls plague a live trivia host built on the Claude API, so its developer measures hedged requests, which add a second attempt's cost for each task that reaches a deadline. The hedged build is the quickest, and he is about to present it alone.

Once a latency lever that costs money has been measured, two results lead the report side by side. One is the best configuration at no more than today's cost. The other is the best within the cost limit that the owner set.

The first shows what the changes give with no money added. The gap between the two is what the extra dollars buy. Showing only the dearer build would hide what the other changes did. The report recommends one, says what would change that choice, and leaves the decision to the owner.